**Default field names for single sign-on in Claude for Government**

Over SAML, Claude for Government looks by default for `firstName` and `lastName`, and its email default covers the attribute names in common use. Over OpenID Connect (OIDC), it expects the standard claims `given_name`, `family_name`, and `email`. Some identity providers deliver these three fields under different names. In that case the tenant administrator goes to the OIDC or SAML section of the single sign-on settings and opens the **Attribute mapping** panel.